A choice field in an MCP (Model Context Protocol) form-mode `elicitation/create` request can be single-select or multi-select, and each kind has titled and untitled variants. Single selection uses `UntitledSingleSelectEnumSchema` or `TitledSingleSelectEnumSchema`, together called `SingleSelectEnumSchema`. Multiple selection uses `UntitledMultiSelectEnumSchema` or `TitledMultiSelectEnumSchema`, together called `MultiSelectEnumSchema`. A third option, `LegacyTitledEnumSchema`, is slated for removal in a future version, and `TitledSingleSelectEnumSchema` should be used in its place. The 2026-07-28 specification gathers all three under the union type `EnumSchema`.